An engineering manager at a game studio blocked a local helper tool in Claude Code by listing its start command. A week later a programmer was using the same tool again, simply launched with a slightly different command line.

A `serverCommand` entry in `deniedMcpServers` blocks only the precise command written in it; the same MCP server started another way still loads. Limiting what can run calls for an allowlist instead. The manager lists each permitted local server by command and each permitted remote server by URL in `allowedMcpServers`, then sets `allowManagedMcpServersOnly: true` alongside it in managed settings (an administrator-controlled source):

```json
{
  "allowedMcpServers": [
    { "serverCommand": ["node", "server.js"] },
    { "serverUrl": "https://mcp.example.com/*" }
  ],
  "allowManagedMcpServersOnly": true
}
```

Without that last key, users could broaden the allowlist from their own settings files. Some servers still skip the allowlist check.